Omar adds a "Mark complete" control to the task list his team uses inside Claude. He wants it to stand out in both light and dark mode without keeping two sets of colors by hand.

The task list is an MCP App, an interactive interface in Claude's conversational flow, which automatically receives the host's style tokens as CSS custom properties. The button example in Claude's design guidelines for MCP Apps pairs the inverse background with the inverse text color:

```css
.button {
  background: var(--color-background-inverse);
  color: var(--color-text-inverse);
  font-weight: var(--font-weight-semibold);
  border-radius: var(--border-radius-md);
}
```

Both color tokens adapt to the mode automatically. In light mode the button shows `#FFFFFF` text on `#141413`, and in dark mode `#141413` text on `#FAF9F5`. The label has weight `600`, and the corners are `8px`.